Several teams contribute specialist agents to a home renovation planner, and each team chooses the sites its agent may consult. The lead developer wants one review rule that keeps a specialist from ending up with web tools that fail on every call.

For a multiagent session on Claude Managed Agents (beta, header `managed-agents-2026-04-01`), the rule is containment: keep the `allowed_domains` of each agent listed in `predefined_agents` inside the `allowed_domains` of the session's agent. These lists name the only hosts `web_search` or `web_fetch` can reach, and a host must be covered by all of them. With no domain in common, every call returns a `url_not_allowed` error that includes `no domain is permitted`.

A listed domain also covers its subdomains, so if the session's agent allows `example.com`, a plumbing specialist can safely list `docs.example.com`. A specialist listing only `example.org` would need that domain added to the session agent's list first.